**Q: Keyboard only. How do I jump from the slide to the thumbnails or the toolbar in Claude Slides?**

Use F6. The editor in Claude Slides, the presentation template for Claude artifacts, is divided into five areas: the toolbar at the top, the slide you're editing, a formatting toolbar that floats over the selection, the list of slide thumbnails, and the properties panel. F6 moves to the next area, and Shift+F6 moves to the previous one. Cmd+F6 on Mac or Ctrl+F6 on Windows can stand in for F6, with or without Shift. When you return to an area, it remembers where you last were.

If F6 seems dead, check for an open menu, pop-up, or dialog. The key is paused while one is open, and also while you're presenting.